**Worked calculation: the effort-mix line for Claude Opus 5.5**

Effort trades intelligence for latency and cost within a single model. A team can land between two effort levels by sending a share of its tasks to each. This calculation rebuilds the comparison line from Anthropic's October 2026 benchmark of 134 coding tasks on Claude Managed Agents, where no thinking option was set, so thinking was on and the model chose when to think.

**Endpoints.** Claude Opus 5.5 alone at `medium`, its default effort, passed 72.1% at $4.78 USD per attempt ($6.63 USD per pass), the highest rate and cost measured. At `low` it passed 63.0% at $1.84 USD ($2.92 USD per pass), the lowest of both. The drop was 62% in cost (95% interval 59% to 64%) and 9.1 points in passes (5.0 to 13.3).

**Slope.** 9.1 points divided by $2.94 USD is about 3.1 points per dollar.

**Line value at each subagent cost.** The alternative is Claude Opus 5.5 at `medium` with Claude Haiku 5.5 subagents at `medium`.

- With a delegation prompt, it cost $3.27 USD. The line gives about 67.4% there, and the setup passed 67.9%: 0.5 points more (2.3 fewer to 3.2 more).
- With no added prompt, it cost $3.35 USD. The line gives about 67.7%, and the setup passed 68.8%: 1.1 points more (1.2 fewer to 3.3 more).

**Interpretation.** Both intervals span zero, so subagents sat neither above nor below the mix at equal cost. The line is arithmetic between two results; no mixed-effort configuration was actually run, and the `low` versus `medium` comparison was added after the runs.